**My understanding is that Adobe for Claude can look up my Creative Cloud files without me leaving the chat. Is that correct, and is search all it does with them?**

That's correct, and search is one of three related abilities. Adobe for Claude, Adobe's plugin in the Claude marketplace, can search, organize, and summarize content directly from your conversation. Searching means finding Creative Cloud assets. Summarizing applies to documents, and organizing means managing files. All three are listed together as one key capability, separate from the plugin's design, PDF, photo editing, and channel resizing capabilities.